**We have our CRM hooked up to Claude already, and I'm thinking about adding LawVu for the legal team. Would Claude be able to use both in one report, or does each stay separate?**

They can be used together. According to LawVu's Claude marketplace listing, LawVu data can be combined with information from other connected systems for cross-system reporting and analysis. The listing gives CRM and HR platforms as its examples of such systems. LawVu, which calls itself the legal operating system for in-house corporate legal teams, supplies the legal side of that picture, including matters and contracts, while the other information comes from whichever systems are also connected to Claude.